**Q: If I set `MFG_DOWNTIME_COST_PER_HOUR`, that wins over the downtime rate in our plant profile, yes?**

Yes. The daily-production-report skill in Claude for Manufacturing resolves the downtime cost-per-hour in a fixed order: `MFG_DOWNTIME_COST_PER_HOUR` if it is set, then a confirmed rate in the plant profile, then a placeholder in the profile, which gets the label "placeholder rate — not confirmed". Whichever applies, the report names where the rate came from next to the priced downtime. The skill is designed for an unattended overnight run, so there is no one to ask. When neither the variable nor the profile supplies a rate, it prices scrap only and says plainly that downtime is unpriced.